Staff at a travel agency complain that they have to log in again to booking portals inside the Claude desktop app, although they are already signed in on their usual web browser. Help-desk lead Omar goes looking for settings about logins.

Three managed-configuration keys in Claude Desktop on 3P (third-party deployments) are relevant to the built-in browser here. `builtinBrowserDataImportEnabled` appears as "Import cookies from other browsers". `builtinBrowserSignInCodesEnabled` appears as "One-time sign-in codes". `builtinBrowserClientCertificateHosts` names the sites allowed a client certificate in the built-in browser and preview panes.

All three sit in the Capabilities category, and none has an Admin Console badge, so they are not marked as working with that kind of deployment. Unless a label in a key's entry says otherwise, Omar can use an MDM (mobile device management) profile, the local configuration file or a bootstrap server.